Ingrid manages developer tooling. She learns that engineers on the company's subscription plan set phone alarms for the moment their Claude Code allowance comes back, then return to the keyboard just to tell Claude to carry on.

On Claude Code v2.1.234 or later, the alarms are unnecessary. A developer who sees "You've hit your session limit" or "You've hit your weekly limit" can wait and have the interrupted task continue automatically after the reset. In some cases Claude Code starts that wait on its own. In others the developer picks it from:

```text
/rate-limit-options
```

Ingrid can decide for her whole fleet whether Claude Code starts the wait on its own by setting `autoContinueAtUsageLimit` in managed settings. Managed settings can be delivered as server-managed settings, an MDM policy, `managed-settings.json`, or a policy helper.